**Why `CLAUDE_CODE_USE_BEDROCK=1` kept vanishing**

Issues #5 through #13 in Anthropic's riv2025-long-horizon-coding-agent-demo repository, the Long-Horizon Coding Agent Demo that is now archived, shared one root cause: the setting `CLAUDE_CODE_USE_BEDROCK=1` was being erased again and again. Each update sent a complete environment variable list through `update-agent-runtime`, so anything defined only in the Makefile's `launch` target was dropped without warning. The target responsible is `update-runtime-env`, and the onboarding guide's rule is that it and `launch` must stay in sync.